**Q: One Claude Code hook for both writes and edits: how? I want Prettier on both.**

Join the tool names with a pipe in the matcher, the field that filters which tools trigger a hook. Anthropic's December 11, 2025 hooks article does this with PostToolUse, the Claude Code hook that fires after a tool completes successfully:

```json
{
  "hooks": {
    "PostToolUse": [
      {
        "matcher": "Write|Edit",
        "hooks": [
          {
            "type": "command",
            "command": "prettier --write \"$CLAUDE_TOOL_INPUT_FILE_PATH\""
          }
        ]
      }
    ]
  }
}
```

The matcher `"Write|Edit"` triggers for both the Write and Edit tools, so the command runs Prettier on any file that Claude writes or edits.